One tool in Anthropic's example loop for async tools on the Claude Messages API goes without any description or input schema. Both custom tools, `run_tests` and `list_packages`, spell out a `name`, a `description` and an `input_schema`. The exception lists only its type, its name and `max_wait_seconds`. It is the wait tool, declared in Python as follows, with the constant `MAX_WAIT_SECONDS` equal to 600:

```python
{"type": "wait_20261101", "name": "wait", "max_wait_seconds": MAX_WAIT_SECONDS}
```